**Worked Example: Matching Production Questions to Datadog Connector Tools in Claude**

According to its Claude marketplace listing, the Datadog connector lets users ask questions about their production applications and identify, visualize and remediate issues in their critical services. This hypothetical example follows an engineer whose checkout service is returning errors. The listing gives tool names without descriptions, so each step pairs a question with the tools whose names match its subject.

**Step 1. "Is there an incident for checkout?"** The connector has two incident tools, `search_datadog_incidents` and `get_datadog_incident`.

**Step 2. "What does checkout depend on, and which hosts are involved?"** Services, their dependencies and hosts each have one search tool: `search_datadog_services`, `search_datadog_service_dependencies` and `search_datadog_hosts`.

**Step 3. "What do the logs show?"** Logs have a pair of tools, `search_datadog_logs` and `analyze_datadog_logs`.

**Step 4. "Were there any events around that time?"** Events also have a pair, `search_datadog_events` and `aggregate_events`.

**Step 5. "What do the traces and spans show?"** Three tools carry these names: `search_datadog_spans`, `aggregate_spans` and `get_datadog_trace`.

**Step 6. "Do we have a dashboard for checkout?"** The one dashboard tool is `search_datadog_dashboards`.

Across the six questions, the engineer touches 13 tool names: two for incidents, three for services, dependencies and hosts, two for logs, two for events, three for traces and spans, and one for dashboards. The order of the steps is the engineer's own choice in this example and is not a sequence that the listing prescribes.